Graphite's Claude-powered code reviewer automatically generates a fix suggestion when it identifies an issue. Developers can implement the suggested fix with a single click. According to Anthropic's Graphite case study, this reduces the time spent in the traditional fix-and-review cycle, in which developers make fixes and then go through re-reviews.